Skiers post slope-condition reports in a resort's app. Staff want every flagged report shown with three things: which post it is, which rules it breaks, and why. The developer, who reviews reports in groups with Python, has been asking Claude for a free-form summary and picking it apart by hand.

Anthropic's batch content moderation prompt for the Claude API, sent to `claude-haiku-4-5-20251001`, asks for exactly those three pieces in each item of a `"violations"` array:

```
{
  "violations": [
    {
      "id": <message id>,
      "categories": [list of violated categories],
      "explanation": <Explanation of why there's a violation>
    }
  ]
}
```

The `id` is the message's position in the batch, `categories` lists the unsafe categories that were violated, and `explanation` states why there's a violation. The prompt tells Claude to respond with ONLY a JSON object in this format.